# Incident review: a partly failed slide-captioning batch on the Claude API

This practice scenario follows a team that captions lecture slides with Claude Opus 5.6 in a message batch, a group of Messages API requests submitted together.

**Observation.** Some requests succeeded and others came back `errored`. Every failed request referenced slides through a `url` source, and every successful one used base64 data.

**Cause.** An organization admin had turned off **Allow images and PDFs by URL** in the Claude Console. Replaying one failed item as a single Messages API request produced the error code `organization_media_urls_disabled`. In a batch, each request with a URL image or PDF errors individually. Base64 and `file_id` sources continue to work.

**Fix.** The team uploaded the slides with the Files API and referenced each by `file_id`. This choice had a second effect. Images sent to Claude cannot otherwise be deleted by the user, but Files API uploads can be deleted through the Files API, so superseded slides could be removed. Uploaded images are not used by Anthropic for model training.

**Checks added during the rewrite.**

- Format: only JPEG, PNG, GIF and WebP are accepted. Animations are unsupported, and just the first frame is used.
- Count: an API request holds at most 600 images, or 100 on a model with a 200k-token context window. The cap of 20 per turn belongs to claude.ai, where the team had prototyped.
- Dimensions: a 45-slide request has more than 20 images, which triggers a tighter per-image dimension limit. The team resized slides so that neither side exceeds 3,000 px.
- Size: requests with many large images can fail before the 600-image count, even with the Files API, so large slides are downsampled before upload.